**Q: My Claude Managed Agents run reviews a few hundred contracts. What can I do so that one agent going wrong doesn't sink the whole job?**

State the failure handling you want in the system prompt. With dynamic workflows (Managed Agents, beta), the agent writes the workflow that coordinates a run's many agents, and it writes that workflow from what its prompt says. For a contract reviewer, add:

```text
One agent failing must not fail the run. List a contract whose agent failed as not covered.
```

The first sentence asks for a workflow that carries on past an individual failure. The second asks for affected contracts to be reported, so you can see which ones received no review. For another domain, replace "contract" with your own item, such as a file or a record.